**Pausing a tool function for the client's answer**

One way to write an MCP (Model Context Protocol) tool that needs extra input is to stop mid-function until the client replies, so that the same process runs the work before and after the question. This Python sketch shows the shape:

```python
def my_tool():
  do_work()
  await elicit_more_info()
  do_more_work()
  return tool_result
```

It suits servers that are single-process or have sticky routing of requests. SEP-2322 (Multi Round-Trip Requests, created 2026-02-03) presents this code as in-line elicitation, the older style that its multi round-trip model replaces.